Nutrient PDF Editor, a Claude marketplace plugin for viewing, annotating, filling in and redacting PDFs, includes five tools for searching and reading a PDF:

- `search_exact_text`
- `read_document_information`
- `read_page_info`
- `get_page_image`
- `read_text`

One of the five is a search tool, three have names that begin with `read_`, and the remaining one gets a page image.